**Cache diagnostics on the Claude API**

Cache diagnostics compares consecutive requests on the server to find why a prompt cache missed, which removes the need to log payloads. It exists only on platforms that offer it, and it is opt-in. Every request must include a `diagnostics` object. The first one sets `previous_message_id` to `null`:

```json
"diagnostics": {"previous_message_id": null}
```

Each later request sets it to the `id` of the previous response:

```json
"diagnostics": {"previous_message_id": "<previous response id>"}
```